Reading the right samples for pixel (x, y) of a YUV420 frame needs one formula for luma and another for chroma. In the partner-built Zoom plugin's SDK wrappers guide, luma sits at `y * width + x`, while chroma sits at `(y / 2) * (width / 2) + (x / 2)`, with both coordinates and the width halved. The chroma values are then shifted down by 128:

```cpp
int U = uPlane[uvIndex] - 128;
int V = vPlane[uvIndex] - 128;
```

The guide names the two offsets `yIndex` and `uvIndex` inside its `convertYUV420ToRGB` function.